`null` is a possible category on a Claude API refusal, alongside the six named values such as `cyber` and `bio`. For a benign request that is refused with a `null` category, the recommended handling has two parts. The application retries the request on a fallback model, which is another model that can take the same request, and it shows a message of its own.